# Worked example: one sandboxed session in Claude Code 2.1.353

Maya uses Claude Code 2.1.353 (December 18, 2026) in a foreground terminal session, with commands running in the sandbox, which can block the sites that commands try to reach. Four changes from that release come up during her afternoon.

**An approval request.** Her company's gateway has turned on `sandbox.autoAllowBashIfSandboxed` in its managed settings. Version 2.1.353 changed Claude Code to ask for approval in that situation, so Maya is asked.

**A clean build.** Claude proposes this command:

```bash
rm -rf build
```

It is an `rm -r` on its own with a relative path, so the Bash permission prompt shows which folder it runs in. Maya sees that it is the project she intended and approves.

**A site allowed by mistake.** The sandbox blocks a site, and Maya chooses to always allow it. A little later she changes her mind, opens `/permissions` and deletes the rule. The "always allow" ends immediately. No restart is needed, because the release made deletion take effect at once in foreground sessions.

**Moving to the background.** A sandboxed download is still in progress when Maya types `/background`. The running command would lose its network access, so Claude Code asks before going on, a check that 2.1.353 introduced. She declines and waits for the download to finish.